**When on-computer SSH and local-session restrictions stop applying in older Claude Desktop**

On Claude Desktop versions earlier than v3.1623.0, certain restrictions set only on the computer lose effect by default after Desktop fetches server-managed settings, because from then on those keys come only from the server side. Administrators supporting such versions therefore repeat each key in server-managed settings. Starting with v3.1623.0, Desktop consults both that source and Claude Code's MDM policy or managed settings file on the computer. The affected keys are `sshHostAllowlist`, `disableDesktopLocalSessions` and `disableSshSavedPasswords`.